An independent record label is cleaning up decades of track credits. The catalog manager first spends a while agreeing on naming rules with Claude Fable 5.2, then leaves it to fix every release overnight. The developer assumed the whole session had to use one thinking setting.

It doesn't: a single workflow on Claude Fable 5.2 can mix effort levels. Plan and iterate on the rules at `medium`, where turns finish sooner, then raise effort for the long, unattended part, for example to `high`. Per-message effort (beta, `mid-conversation-output-config-2026-07-01` header) makes the switch inside the conversation while keeping the prompt cache. A change holds until another one replaces it, so the higher level is still active when the manager returns in the morning unless the app sets `medium` again. On platforms without per-message effort, set a new top-level `effort` value, which can invalidate the cached messages.